An earnings update is expected to read in an institutional tone, with informal language left out. The terms it uses should stay the same from start to finish, and its financial notation should be proper. Those four expectations are checklist items under the heading "Professional Standards" in the writing style checklist of `best-practices.md`, a reference file for the earnings-analysis skill in the earnings-reviewer plugin of Anthropic's anthropics/financial-services repository.